A data analyst at a chain of fitness studios wants dozens of tables from the membership application copied into the company's data warehouse. He needs past records loaded first, and then the copy kept current without reloading everything each time.

Celigo calls this a sync, part of Celigo Data Ingestion. Celigo syncs are managed pipelines that replicate many tables from a source application into a data warehouse, with features that include a historical backfill and incremental runs. The backfill corresponds to his load of past records, and incremental runs correspond to the ongoing updates. The Celigo plugin for Claude includes a skill called `building-syncs` for building them, which makes it the relevant skill when the goal is many-table replication into a warehouse.